Leila designs interfaces and has connected an MCP server that captures screenshots of her staging site. She wonders whether she must describe each capture in words, or whether Claude Code lets Claude look at the picture.

Claude can look at it. When an MCP tool returns a PNG, JPEG, GIF, or WebP image, Claude sees it inline in the conversation with no extra step from her.

The inline copy isn't guaranteed to match the original, though. It may be scaled down or compressed so that it fits the model's image size limits, which matters when Leila asks about fine detail in a very large capture. On Claude Code v2.1.283 or later, with session persistence left on, the original bytes are also saved to a file and Claude receives the path, so it can crop the full-resolution version.